To let an agent in Claude Managed Agents request a call that your own process will authenticate, the agent definition needs to describe the call and nothing secret. A name identifies the tool, and a schema states the input that it takes. For Linear queries, where the host holds the key, the result is a custom tool entry, shown here in TypeScript:

```ts
// Agent template: no credentials here
tools: [
  { type: 'custom', name: 'linear_graphql', input_schema: { /* query, vars */ } },
]
```